`scheduledAt` is the field that sets the send time of a HubSpot social post in the social-content-engine skill of Anthropic's Small Business plugin. It takes an ISO 8601 time that includes a timezone offset, and it must be in the future relative to the time of the API call. The skill's request example shows:

```
"scheduledAt": "2026-06-03T10:00:00Z"
```

Unless the owner specifies otherwise, Claude is to use noon local time in the owner's timezone.